A product manager wants to see how a store-operations assistant answers, and what a question costs, before any engineer builds a screen for it.

The merchant agent in Anthropic's anthropics/commerce-agents repository has a terminal console in its Claude Agent SDK package, `merchant_agent_sdk`. Run without arguments, it opens a chat with the mock store; with `--once` and a message, it handles a single turn:

```bash
python merchant-agent/runtime-agent-sdk/main.py
python merchant-agent/runtime-agent-sdk/main.py --once "how did last week go"
```

The console prints four things: the reply, each presentation payload (the data a host would render as UI) as JSON, the tools that were called, and the cost. That output lets the manager compare the wording of an answer with the calls behind it and its price.